Leaving the access type out when you create a Claude API user profile classifies the end customer as someone who uses your product, recorded as `application`. That default is wrong for a company that purchases API access from you, through a gateway for instance. For such a company, the body of `POST /v1/user_profiles` must state the type explicitly:

```json
{ "access_type": "passthrough" }
```

All fields on a user profile are optional apart from this one case of setting `access_type` to `passthrough`.